The marketing director of a hotel group has staff who specialize: one runs newsletters, another watches what people say online, a third buys ads. She asks whether their requests can go to specialist agents or must all go to one generalist.

In the Helena by Enrich Labs connector for Claude, Helena is the default agent. Enterprise plans can also route requests to four other agents:

- Angela, for email
- Kai, for social listening
- Sam, for SEO and content
- Paul, for paid advertising

The plan is the deciding condition, since the listing offers this routing for Enterprise plans. On such a plan, her newsletter work matches Angela, the monitoring of online talk matches Kai, and ad buying matches Paul. Sam would take search and content requests.